Each time Claude runs `cd`, or another shell command in the main conversation moves Claude Code to a different working directory, a hook can react to the move. The event that carries this is called `CwdChanged`. Matchers, which filter when some other hook events run, aren't supported here, and the hook is invoked for every such directory change.